A market intelligence agent uses Claude with a server tool to compile competitor briefs. Its developer set an output cap, a time limit and a cap on tool calls, then wrote a loop that continues every paused response. One brief used far more than those numbers suggested.

The loop relies on Resumable Messages, a beta feature of the Claude API (beta header `resumption-2026-10-08`) in which one turn can span many requests. Each of these settings limits only one request, not the whole resumed turn:

- `max_tokens`
- `server_timeout_minutes`
- a server tool's `max_uses`

A turn of five requests can thus exceed what any of these values allows a single request, and the API bills each request it serves. A real ceiling for the brief has to come from the application: add up `usage` across the requests and stop at a limit chosen for the turn.